**Troubleshooting: my tool is not being called from code execution**

*Symptom.* You want programmatic tool calling, the Claude API feature where Claude's code in a code execution container calls your tools, but you don't see calls coming from that code.

*Check the tool version.* The request must include the code execution tool at `code_execution_20260120` or a later version:

```python
{"type": "code_execution_20260120", "name": "code_execution"}
```

*Check your tool definition.* A tool becomes callable from within code execution when its definition includes this field alongside `name`, `description` and `input_schema`:

```python
"allowed_callers": ["code_execution_20260120"]
```

*Check the model.* Claude Haiku 4.5 is an easy trap: it takes `code_execution_20260120` and later tool versions but doesn't support programmatic tool calling. The Models API answers the question ahead of time through the model's `capabilities.code_execution.supported` value. The supported models, by family, are:

- Fable: `claude-fable-5-2`, `claude-fable-5-1`, `claude-fable-5`
- Mythos: `claude-mythos-5-2`, `claude-mythos-5-1`, `claude-mythos-5`, `claude-mythos-preview`
- Opus: `claude-opus-5-6`, `claude-opus-5-5`, `claude-opus-5`, `claude-opus-4-8`, `claude-opus-4-7`, `claude-opus-4-6`, `claude-opus-4-5-20251101`
- Sonnet: `claude-sonnet-5-6`, `claude-sonnet-5-5`, `claude-sonnet-5`, `claude-sonnet-4-6`
- Haiku: `claude-haiku-5-5`

*Related symptom: the response ends with no final answer.* If it shows `stop_reason: "tool_use"`, the feature may be working as designed. Code execution pauses whenever the code calls one of your tools. Look for a `container` ID and a `tool_use` block whose `caller` field points to the code execution run behind the call. Return the tool result, and the code resumes and runs to completion.